**Hitting a limit and getting no token to continue with**

A Claude response can run into its output limit, a server timeout or a turn pause and still offer no `available` token. The stop reasons for these cases are `max_tokens`, `server_timeout` and `pause_turn`, and `stop_details.resumption` then has a different type, such as `unavailable`. A turn that simply ends shows a value such as `end_turn`. With the Resumable Messages beta enabled, every response includes `stop_details`, and the field that separates these situations when the token is absent is `stop_reason`.